The lore keeper in a tabletop-campaign app should draw on the game master's own notes and stay off the internet. So far the only safeguard is a sentence in its instructions: "Never browse."

Claude Managed Agents (beta) lets the developer switch those tools off in configuration. The `agent_toolset_20260401` toolset, listed in the agent's `tools`, has a `configs` array where an individual tool is named and given `"enabled": false`. For this app the two names are `web_search` and `web_fetch`, each with its own entry:

```json
"tools": [
  {
    "type": "agent_toolset_20260401",
    "default_config": { "permission_policy": { "type": "auto" } },
    "configs": [
      { "name": "web_search", "enabled": false },
      { "name": "web_fetch", "enabled": false }
    ]
  }
]
```

The neighboring `default_config` has a different job. It holds the toolset's default permission policy, here `{"type": "auto"}`. The block goes in the CreateAgent body.